**Running a cloud Claude Code task once or by cron**

Since December 1, 2026 (Claude Code 2.1.334), a cloud scheduled task created by hand on claude.ai/code with no repository has in most cases been a Claude Code task that opens on that site, not a Chat task. Such cloud Claude Code tasks can be set to run a single time or to follow a cron schedule. The options for that are in the New scheduled task dialog of Claude Code on the web, where the frequency menu lists One-time and Custom.